# What a plugin usage row counts: users, invocations and sessions

Each row returned by the Claude API's Get Plugin Usage endpoint (`GET /v1/organizations/analytics/plugins`) measures a plugin in three units: people, invocations and sessions.

Two fields count people. `distinct_user_count` covers every distinct user with recorded install or invocation activity for the plugin on the requested day, so a member who installed it and never ran it is included. `install_count`, which can be a number or null, is narrower: it counts the distinct users who installed the plugin that day. Despite its name, its unit is users. When a request uses date-range mode (selected with `starting_date`), both figures are recomputed as exact distinct counts over the whole window and are never sums of the daily values.

One field counts events. `invocation_count` is the number of plugin invocations on the requested day.

Sessions are reported per product surface, in nested objects that share the field name `distinct_session_plugin_used_count`. Under `claude_code_metrics` it is the number of distinct Claude Code sessions in which the plugin was invoked, and under `cowork_metrics` it is the same for Cowork sessions. Either value is null on aggregated rows where a distinct count cannot be computed.

A third object, `chat_cowork_unified_metrics`, applies the Cowork measure to plugin use recorded while members had Chat and Cowork unified turned on. That feature places Cowork's capabilities inside claude.ai chat. Its count is null on aggregated rows or in date-range mode where it cannot be computed, and the whole object is left out of the response where Chat and Cowork unified is not available.